You may know that a category named `cost_code` exists in your Claude Enterprise organization without knowing its ID. Put your Admin API key in the `ANTHROPIC_API_KEY` environment variable and run this Python SDK loop:

```python
client = anthropic.Anthropic()

for tag_key in client.beta.organization.apps.project_tag_keys.list():
    print(f"{tag_key.key}: {tag_key.id}")
```

Each line shows one active tag key, ordered from newest to oldest. The call behind it, part of the project tags beta, is `client.beta.organization.apps.project_tag_keys.list()`.